**Q: `memories.retrieve()` only ever shows me the newest text. How do I see what the memory said last week?**

That behavior is by design. In Claude Managed Agents memory stores (beta), the live call `GET /v1/memory_stores/{memory_store_id}/memories/{memory_id}` always returns the latest version of a memory. Earlier states are memory versions, immutable snapshots with `memver_...` IDs, and you reach them through the memory version endpoints. List the versions to find the ID you want, then fetch it. In Python, where `version_id` is that ID and `store` is the memory store:

```python
version = client.beta.memory_stores.memory_versions.retrieve(
    version_id,
    memory_store_id=store.id,
)
print(version.content)
```

Those endpoints return retained history only. Each version is kept for 30 days after it's written, so a snapshot from last week is still inside the window.